**`SKILL.md` for a per-directory Claude Code skill**

`SKILL.md` is the file that defines a Claude Code skill, and it sits inside the skill's own folder. Create the folder first:

```bash
mkdir -p packages/api/.claude/skills/api-testing
```

Then write `packages/api/.claude/skills/api-testing/SKILL.md`, which opens with frontmatter giving a `name` and a `description` and continues with the instructions in Markdown:

```markdown
---
name: api-testing
description: Testing patterns for the API package. Use when writing or modifying tests in packages/api/.
---

## Running tests

- All tests: `npm test`
- Watch mode: `npm test -- --watch`
```